Taking sequencing data from FASTQ files through alignment, QC (quality control) and variant calling is one genomics workflow that Anthropic lists for its research product. Related entries are the design and analysis of CRISPR screens, phylogenetic and evolutionary analysis, and single-cell RNA-seq work made up of clustering, identifying markers and analyzing treatment response. All of these are analysis use cases of Claude Science, as set out in its product guide.